Staying within JSON Schema matters more on Claude Sonnet 5.6 than it did on Claude Sonnet 5.5. Suppose a product-catalog service sends a schema for structured outputs and begins receiving 400 errors after the upgrade. Keywords from outside the standard are worth inspecting, since Claude Sonnet 5.6 rejects most of them, and strict tool use follows the same rule. The service should remove or replace each nonstandard keyword, with `nullable` being one example.